**Naming an MCP tunnel is a one-time decision**

The name typed in when a Claude Enterprise MCP tunnel is created can't be edited later, so the Owner should settle on it beforehand. Once the tunnel exists, two values identify it: a string with the prefix `tnl_`, which is the **Tunnel ID**, and a hostname like `abc123.tunnel.anthropic.com`, which is the **Domain**. The place to begin is claude.ai, where **Organization settings > Tunnels** holds the **Create tunnel** button.